**`initial_events.user_message.content.image.source.base64`**

`initial_events.user_message.content.image.source.base64` is a nested attribute of the `anthropic_beta_deployment` data source in the Anthropic Terraform provider (`anthropics/anthropic`). It describes an image given as base64 in an initial user message, one of the events sent to each of the deployment's sessions immediately after creation. Its two attributes are read-only Strings: `data` is the base64-encoded image data, and `media_type` is the image's MIME type, for example "image/png", "image/jpeg", "image/gif" or "image/webp".

```text
initial_events.user_message.content.image.source.base64
  data        (String, read-only)
  media_type  (String, read-only)
```